# Porting guide: the message thread helper, language by language

Message threads (Claude Messages API beta, header `message-threads-2026-08-12`) send only new messages each turn. Each entry gives the SDK helper's calls for streaming, the finished response, the beta tool runner (threaded by default) and parsed output.

**Python** streams with `thread.stream(...)` and finishes with `stream.get_final_message()`. `thread.tool_runner()` attaches a runner, and `tool_runner(..., thread=False)` runs unthreaded.

**TypeScript** pairs `thread.stream(...)` with `stream.finalMessage()`. Attach with `thread.toolRunner()`; opt out with `toolRunner({ ..., thread: false })`. Both languages parse through `thread.parse(...)`.

**Ruby** uses `thread.stream(...)` and `stream.accumulated_message`. The runner is `thread.tool_runner`, or `tool_runner(..., thread: false)` without a thread. Passing `output_config: {format: MyModel}` to `thread(...)` gives you `reply.parsed_output`.

**C#** calls `thread.SendStreaming(...)`, whose request waits until reading begins, then `thread.LastMessage`. `thread.ToolRunner(tools)` attaches, and `ToolRunner(parameters, tools, thread: false)` opts out. Typed output comes from `client.Beta.Messages.Thread<T>(...)`.

**Go** calls `thread.SendStreaming(ctx, params)` and `thread.LastMessage()`. Its attached runner is `thread.NewToolRunner(tools)`, and `BetaToolRunnerParams{DisableThread: true}` disables threading. `Send` fills the struct referenced by `Params.OutputConfig.Format.Schema`.

**Java** has `thread.sendStreaming(...)` and `thread.lastMessage()`. Use `thread.toolRunner()` to attach and `ToolRunnerCreateParams.builder().thread(false)` to opt out. Combine `thread(...)` with `outputConfig(MyClass.class)` for parsed results.

**PHP** names streaming `$thread->sendStream(...)` and the result `$thread->lastMessage()`. `$thread->toolRunner()` attaches, and `toolRunner(..., thread: false)` runs without a thread. When `outputConfig` names a model class, `send()` puts `parsed` on the text blocks.